IAM role scope determines how far a self-hosted Claude Managed Agents (beta) worker can reach on Claude Models on Google Cloud (Anthropic managed), and that scope is the whole Google Cloud project. The role applies to all workspaces in the project, so none of them is beyond the worker merely by being a separate workspace. On this platform you write your own worker, which calls the Environments Work endpoints and authenticates with the platform's credentials instead of the environment service key.